The skill `devexpress-blazor-pivot-table` comes with DevExpress Blazor Components, a plugin in the Claude marketplace. It builds and configures the DevExpress Blazor Pivot Table, `DxPivotTable`, which is an interactive pivot grid / cross-tab analysis component for Blazor. The skill is used for pivot-style aggregation across rows and columns, such as sum, count and average.